**Q: Hi, first time configuring email for risk detection on self-hosted Claude Managed Agents. The log has `the certificate is signed by an authority this host does not trust`. Who doesn't trust whom here?**

Your Managed Agents server doesn't trust the certificate authority, meaning the issuer, that signed the mail server's certificate. There are two ways out:

1. Use a certificate from an authority that your server already trusts.
2. If the authority is your own, set up the Managed Agents server to trust your own certificate authority.

Restart the server after either fix. You can see this message in `check-mail` output as well as in the log. Don't confuse it with `the certificate is not valid for the configured host`, which is fixed by changing `mail.host` to a name on the certificate.